A film festival's agent tallies jury scores with shell scripts and drafts program notes. The developer does not want a stray command uploading the score file somewhere, and above all does not want the winner's name out before closing night.

Claude Managed Agents (beta) has two controls against data leaving over an open network, for example a `bash` command posting a file to an outside host. They are limited networking for the environment and the `web_fetch` domain list. The developer sets both.

Neither control stops an agent from placing data it is allowed to read into its own reply or tool output. The winner's name could surface in a drafted program note. Data that must never leave the sandbox should not be put there, so the final results stay out of it.